`ls -1 "$PWD"/slide-*.jpg` is the last command in the slide-to-image workflow of the pptx skill, part of Anthropic's anthropics/skills repository. It lists the rendered slide images as absolute paths:

```bash
ls -1 "$PWD"/slide-*.jpg
```

The skill's instruction to Claude about this output is set in bold: "Pass the absolute paths printed above directly to the view tool."